**Should I deny uploads whose `session_id` is null or unknown to us?**

*It feels suspicious when a file isn't tied to a conversation we recognize.*

Leave `session_id` out of the decision. In a file frame, the request that Inference hooks file checks (beta, Claude Enterprise, with **Check files** on) send for a covered upload, the field simply repeats the conversation identifier the app supplied. It is `null` when there's no session, so a null value is an expected case. A populated value isn't evidence either: it doesn't establish that the conversation exists, and it doesn't establish that the member uploading the file owns it. Neither an allow rule nor a deny rule should rest on it.